**Default connectors on a new cloud scheduled task**

Connectors, the claude.ai MCP integrations on your account, are all included by default when you create a Claude Code cloud scheduled task (formerly a routine, in research preview). Remove any the task doesn't need, which limits the tools Claude has access to during the run. You can add connectors directly in the task's creation or edit dialog. Outside that dialog, manage or add them at claude.ai/customize/connectors or from the CLI:

```
/schedule update
```